**Q: We'd rather not run a backend just for Zoom tokens. It's fine to bundle the SDK secret in our React Native build and create tokens on the device, isn't it?**

The Zoom plugin for Claude, in Anthropic's knowledge-work-plugins GitHub repository under `partner-built/zoom-plugin`, says not to. Its security model for the Zoom Meeting SDK React Native wrapper contains two rules that exclude this design: "Generate tokens server-side only" and "Never ship SDK secret in the app." The wrapper's tokens are the Meeting SDK JWT, passed to `initSDK` as `jwtToken` for SDK authorization, and the ZAK token, passed to `startMeeting` as `zoomAccessToken` for a host start. Under the plugin's rules, token generation happens on a server and the secret stays out of the app.